Dmitri has a deployment routine and some background notes about his service. He wants to start the routine himself on release days, and he would like Claude Code to pick up the notes unprompted when they matter. He suspects this takes two different mechanisms.

Skills handle both, and they are the most flexible Claude Code extension. A skill is a markdown file that contains knowledge, workflows, or instructions. There are two ways one comes into play: the user invokes it with a command, or Claude loads it automatically when it is relevant. Dmitri starts his release routine by typing:

```
/deploy
```

His background notes can be another skill that Claude loads on its own. He also has a choice of where a skill runs: in the current conversation, or in an isolated context through a subagent, a worker that runs its own loop and returns a summary.